Why can an organization developer on Claude Platform not reach a team's new workspace when the organization's admin already can? Developers and users have to be added to each workspace manually. Admins and billing members skip that step, because their organization role carries over. Billing members automatically receive the Workspace Billing role, and organization admins automatically receive the Workspace Admin role in all workspaces.